An Owner or Primary Owner of a Claude Enterprise organization sees no change in their own updates from Anthropic when the organization turns off feature, tip, and offer emails for members. Someone with a custom role is treated differently: those emails stop for them, even if Owner access is part of the role. Messages to Owners, Primary Owners, and admins about running the organization are untouched either way. These are the scope rules of the "Email updates from Anthropic" setting.